# Lab: guard an MCP connector call with a model check in Python

The MCP connector (beta) lets the Messages API use tools on remote Model Context Protocol (MCP) servers, and it has a defined list of supported models. In this lab the model ID arrives from configuration, so the code checks it before sending anything.

```python
import anthropic

SUPPORTED = {
    "claude-opus-5-6", "claude-opus-5-5", "claude-opus-5", "claude-opus-4-8",
    "claude-opus-4-7", "claude-opus-4-6", "claude-opus-4-5-20251101",
    "claude-sonnet-5-6", "claude-sonnet-5-5", "claude-sonnet-5", "claude-sonnet-4-6",
    "claude-haiku-5-5", "claude-haiku-4-5-20251001",
    "claude-fable-5-2", "claude-fable-5-1", "claude-fable-5",
    "claude-mythos-5-2", "claude-mythos-5-1", "claude-mythos-5",
    "claude-mythos-preview",
}

def ask(model, question):
    if model not in SUPPORTED:
        raise ValueError(f"{model} is not listed for the MCP connector")
    client = anthropic.Anthropic()
    return client.beta.messages.create(
        model=model,
        max_tokens=1000,
        messages=[{"role": "user", "content": question}],
        mcp_servers=[{
            "type": "url",
            "url": "https://example-server.modelcontextprotocol.io/sse",
            "name": "example-mcp",
            "authorization_token": "YOUR_TOKEN",
        }],
        tools=[{"type": "mcp_toolset", "mcp_server_name": "example-mcp"}],
        betas=["mcp-client-2025-11-20"],
    )
```

**Step 1: count the set.** It holds twenty IDs: seven Opus, four Sonnet, two Haiku, three Fable and four Mythos models, the last group including `claude-mythos-preview`.

**Step 2: read the call.** The Python SDK routes it through `client.beta.messages.create`. The usual `model`, `max_tokens` and `messages` are joined by `mcp_servers`, `tools` and `betas`, and the `betas` string matches Anthropic's basic example. The two-field toolset turns on all of the server's tools with default configuration.

**Step 3: trim the server definition.** Decide which keys could be removed. Only `authorization_token` is optional, and it can go when the server does not require one. The strings `type`, `url` and `name` must stay, and `type` currently has no supported value other than `url`.